**What is Office Hours with Boris Cherny, and who was on the Ramp episode?**

Office Hours with Boris Cherny is an interview series hosted by Boris Cherny, the creator of Claude Code at Anthropic. He talks with technical leaders about what is changing for their teams: how they build with Claude Code, how they design their organizations, and the workflow shifts that come with that. The Ramp episode is titled "Building for the model that doesn't exist yet." His guests were Ramp's Chief Technology Officer, Rahul Sengottuvelu, and Staff Software Engineer Austin Ray. The conversation covered treating agents like coworkers, loops versus dynamic workflows, and why the Ramp team refuses to build for the model that exists today.